**Q: Can I take the model value from a usage report row and use it directly to filter the next query?**

Yes. The `model` field in rows from the legacy Claude Enterprise endpoint `GET /v1/organizations/analytics/usage_report` is a model name in the same form that the `models[]` filter accepts, for example `claude-opus-5-5`. Run one query with `group_by[]=model` to see the names, since the field is null without that grouping, and then pass a name back as a filter:

```bash
curl -G https://api.anthropic.com/v1/organizations/analytics/usage_report \
    -H "Authorization: Bearer $ANTHROPIC_API_KEY" \
    -d 'starting_at=2026-09-01T00:00:00Z' \
    -d 'models[]=claude-opus-5-5'
```

A grouped row can still have a null `model` when its usage isn't attributed to a specific model, such as code execution. The API key needs the `read:analytics` scope.